Ingrid, a front-end contractor, is laying out a recipe-sharing app for Zoom cooking classes. Her client asks what a walk-in visitor should see compared with a known Zoom user and with someone who has approved the app.

The Guest Mode example in the Zoom plugin, in Anthropic's knowledge-work-plugins repository, uses a three-tier UI pattern, with one function per tier.

`showGuestView()` is headed "Welcome, Guest!", shows read-only or minimal content, and has a button labeled "Authorize App". `showLimitedApp()` is headed "Welcome!", shows more content than guests get but is still restricted, and has a button labeled "Authorize for Full Access". `showFullApp()` is headed "Full App Access" and makes all features available.

The tiers match the SDK's Unauthenticated, Authenticated and Authorized states. Both restricted views give their button the id `authorize-btn`, which is the element that the example's `promptAuthorize` click handler attaches to.